**Q: I created the OAuth client for in-app Google sign-in. In Claude Desktop on 3P there's a scopes box, so I assume I need to paste the scopes there for Claude Models on Google Cloud (Anthropic managed)?**

Don't fill it in: **Google OAuth scopes** stays empty. For in-app Google sign-in, where users click **Sign in with Google Cloud** and finish in the browser, set **Credential kind** to **Interactive sign-in**. Then copy your OAuth client's values into **Google OAuth client ID** and **Google OAuth client secret**. Those two fields are the ones you supply. Each device needs Claude Desktop 19.28495.1 or later for this method, and you add at least one full model ID under **Models**.